**Q: I put `*.example.com` in a Claude Tag domain entry and figured that covered everything, but requests to `example.com` are blocked. Isn't that what the star is for?**

The star covers subdomains only. In the **Add a domain** dialog, the **Domain** field accepts a wildcard as the leftmost label, and `*.example.com` matches subdomains at any depth but not `example.com` itself. To reach the bare hostname, add another domain entry for `example.com`. Keep in mind that `www.example.com` and `example.com` are different hosts.

Look at **Ports** while you're in the dialog. It should be `443` unless the service listens on another port, in which case that port has to be listed.